**Q: Why does every extra tool step make my Claude API agent slower and more token-hungry?**

Standard tool use treats each call as its own round trip. Claude calls a tool, the result lands in Claude's context, Claude reasons about that result, and only then does it call the next tool. Take three sequential actions: read a profile, look up orders, check inventory. That is three round trips, and each one adds latency and tokens. Most of the intermediate data is never needed again, yet it has still entered the context. For long chains of calls, consider programmatic tool calling, where Claude composes the calls into a script that runs in the code execution container and only the final output returns to Claude.